During a first-piece check, a machinist and an inspector disagree about a hole location. They compare paperwork and discover that they are holding different versions of the same drawing. The machinist assumes that the older copy can be thrown away and left out of the write-up.

Claude for Manufacturing's `ncr-writeup` skill handles it differently. When two revisions of the print are in circulation, the skill records both in the nonconformance report (NCR) and says which revision the part was built to. An NCR must name the requirement that was violated, cited to a document and a locator, so the revision matters to the citation. The skill also notes that having two revisions in circulation "is often the finding rather than a nuisance," so the mismatch belongs in the record.